Deleting only the block named in a Claude API thinking signature error leaves the job unfinished. Any `thinking` or `redacted_thinking` block positioned after the named one must go too, whether it sits in the same message or in a later one. After the retry, none of these blocks should return in later requests. This manual stripping resolves the "bound to a different conversation" error as a substitute for the beta `"drop_block"` value of `thinking.block_binding.prefix_mismatch_behavior`.